**Describing how a custom tool behaves (Claude Agent SDK)**

A developer who wants to declare that a custom tool only reads, or that it may be destructive, can attach true-or-false hints to the tool definition. The Claude Agent SDK calls these hints tool annotations, and a tool can be defined without them. Python code imports `ToolAnnotations` from `claude_agent_sdk` and passes it as `annotations=` on `@tool`. The TypeScript equivalent is an object such as `{ annotations: { readOnlyHint: true } }` supplied as argument five of `tool()`.

```python
from claude_agent_sdk import tool, ToolAnnotations


@tool(
    "get_temperature",
    "Get the current temperature at a location",
    {"latitude": float, "longitude": float},
    annotations=ToolAnnotations(readOnlyHint=True),
)
async def get_temperature(args):
    return {"content": [{"type": "text", "text": "..."}]}
```